Kwame, a freelance developer, found one token in his Slack app's settings and is puzzled when his client's analysis bot asks for a second. He also doesn't want to retype them at each restart.

The Claude Cookbook's Python Slack data analyst bot for Claude Managed Agents (April 8, 2026) needs two different tokens:

- `SLACK_BOT_TOKEN`: the Bot User OAuth Token (`xoxb-...`), copied from OAuth & Permissions.
- `SLACK_APP_TOKEN`: an App-Level Token (`xapp-...`), generated under Basic Information → App-Level Tokens with the scope `connections:write`.

The setup code loads `.env`, prompts for any missing token and saves it there:

```python
load_dotenv(override=True)
for key in ("SLACK_BOT_TOKEN", "SLACK_APP_TOKEN"):
    if not os.environ.get(key):
        os.environ[key] = getpass(f"{key}: ")
        set_key(".env", key, os.environ[key])
```

Adding both to `.env` beforehand skips the prompt. The file is already listed in `.gitignore` and must never be committed to version control.